**Q: Which files does the `siege` judge work from when drafting the proof, and what does it read first?**

In the proof-draft step of the math-proof plugin's `siege` skill for Claude Code, the judge sub-agent is given these files in the run directory DIR:

- `DIR/problem.md`, the problem
- `DIR/notes.md`, its running notes
- `DIR/summary.md`, the running summary
- `DIR/ledger.md`, the claims ledger
- `DIR/round{R}_q*.answer.md`, the round results, indexed in `DIR/index.md`
- `DIR/extra_q*.answer.md`, the answers to extra queries

It reads the problem, notes, summary, ledger and the final round's results first. The final round's results are the newest round answer files that `DIR/index.md` marks answered and not DEGENERATE. Earlier rounds' results and the extra answers are there to consult by name.